The report exception in Claude for Manufacturing's shared reply rules covers three outputs that are read on a page rather than in the chat: the morning report, the Operations page and the supplier bid comparison. If the run wrote the full page somewhere the person can open, the reply becomes a summary of about 150 words. "Somewhere the person can open" means a publish returned its URL, or the page was saved as an HTML file that the reply names. With no file writer and no publish, the page is printed in full in the reply.